A developer at a gym membership platform has just written reporting instructions with Claude's help. They read well, but she does not know whether they work for an assistant that missed the original conversation.

Because the instructions form an Agent Skill, a `SKILL.md` file that Claude loads when relevant, she can test them directly. She starts a fresh Claude instance with the Skill loaded and gives it related use cases. She observes whether it finds the right information, applies rules correctly and handles the task successfully.

Suppose the fourth-quarter report includes the whole year. She returns to the Claude instance that helped author the Skill and states the specifics:

```text
When Claude used this Skill, it forgot to filter by date for Q4. Should we add a section about date filtering patterns?
```